**My Python service passes the Anthropic SDK a function that fetches Idira SWA tokens in memory, so there's no file to inspect. How do I check the claims?**

That function is a token provider. Fetch a JWT-SVID (the identity token Workload Identity Federation exchanges) yourself with py-spiffe, where the workload runs. Set `SPIFFE_ENDPOINT_SOCKET` to the Secure Workload Access (SWA) Agent socket first: `unix:///tmp/swa-agent/public/api.sock` on Kubernetes, `unix:///run/swa-agent/api.sock` on VMs and bare metal.

```python
import base64, json
from spiffe import JwtSource

with JwtSource() as source:
    svid = source.fetch_svid(audience={"https://api.anthropic.com"})
payload = svid.token.split(".")[1]
claims = json.loads(base64.urlsafe_b64decode(payload + "=" * (-len(payload) % 4)))
print("iss:", claims["iss"])
print("sub:", claims["sub"])
print("aud:", claims["aud"])
print("lifetime (seconds):", claims["exp"] - claims["iat"])
```

The script restores the `=` padding before base64url-decoding the payload.